Setting up a vector database for a film recommendation service, a developer hits a required setting that asks how closeness between plot summaries should be measured. Worried that a wrong pick will change which films get passed to Claude, the developer prepares to benchmark every option.

The summaries were embedded with `voyage-4` from Voyage AI by MongoDB, a third-party provider (Anthropic has no embedding model). Voyage AI embeddings work with dot-product similarity, cosine similarity or Euclidean distance, and they are normalized to length 1. That makes cosine similarity equivalent to the dot product, and it makes cosine similarity and Euclidean distance rank results identically. The dot product is quicker to compute than cosine similarity, so it is a practical pick. In Python:

```python
import numpy as np
import voyageai

vo = voyageai.Client()
plots = ["A heist in Paris", "A voyage to Mars"]
doc_embds = vo.embed(plots, model="voyage-4", input_type="document").embeddings
query_embd = vo.embed(["space travel"], model="voyage-4", input_type="query").embeddings[0]
best = np.argmax(np.dot(doc_embds, query_embd))
```